**Q: HCLTech works across a wide range of industries, not only banking and healthcare, correct?**

Correct. Anthropic's October 21, 2026 announcement of its partnership with HCLTech listed the industries for which HCLTech provides solutions: financial services, manufacturing, life sciences and healthcare, technology, semiconductor, telecom and media, retail and CPG, and mobility and public services. The announcement singled out a shorter set when summarizing the deal, saying HCLTech would bring Claude into the solutions it provides for banks, hospitals, telecom companies, and manufacturers. The full list of sectors HCLTech serves is broader than those four types of client.